**Q: I'm new to Claude and copied an old example that imports `HUMAN_PROMPT` and `AI_PROMPT` and calls `client.completions.create()`. It fails on v1 of the Anthropic Python SDK. Is there a new import path?**

There is no new import path. That example uses the legacy Text Completions API, which version 1 of the SDK removed. `client.completions.create()` is gone, and so are the `anthropic.HUMAN_PROMPT` and `anthropic.AI_PROMPT` exports, which have no replacement. Code written this way for the `0.x` releases has to move to `client.messages.create()`:

```python
# Before (0.x)
client.completions.create(...)

# After (v1)
client.messages.create(...)
```

Delete the two imports when you rewrite the call.